**`disableAutoMode` and the Claude Code + Cowork HIPAA configuration**

`disableAutoMode` turns off the auto mode default that Claude Code 2.1.326 (November 16, 2026) introduced for organizations with the Claude Code + Cowork HIPAA configuration. That release made terminal and VS Code sessions in those organizations start in auto mode by default. It also changed how their auto mode actions were checked: on a direct Anthropic API connection, the server-side classifier began checking them, as it does for other organizations.